**Organization settings** in Claude Enterprise shows the results of skill and plugin security scanning to the people who manage the organization's plugins. The results of this check for misuse appear on the **Inventory** tab or the **Plugins** page (https://claude.ai/admin-settings/skills?tab=inventory), and they also appear under **Requests** (https://claude.ai/admin-settings/skills?tab=requests).